# When the iOS Simulator pane strains a Mac

If streaming a simulated device in Claude Code Desktop puts strain on your Mac, you may be able to turn down the video stream. The app under test runs the same way afterward, since only the display of the device in the iOS Simulator pane (a macOS public beta) is affected. Check the pane's **View** menu for two entries, **Frame rate** and **Resolution**. Where they are listed, reducing either one is the recommended adjustment.